A mobile developer keeps watching pull requests turn red because a unit test breaks or the linter complains about formatting. She wonders whether Anthropic ever intended its GitHub assistant to read those automated check results and repair the code itself.

The Claude Code GitHub Action roadmap, the beta-era ROADMAP.md in anthropics/claude-code-action, contains an item on exactly this: "Ability to see GitHub Action CI results". CI, continuous integration, means the automated checks such as tests and linting that run on a pull request. The item was meant to let Claude look at CI failures and then make updates to PRs to fix test failures, lint errors and the like. In the "Path to 1.0" list this entry is struck through, one of two items marked that way among the eight.